**Troubleshooting: 400 errors after changing only the model ID to `claude-opus-5-6`**

*Symptom.* Messages API requests succeeded on the previous model. After the model ID was replaced with `claude-opus-5-6` and nothing else was touched, some of them return a 400 error.

*Cause.* A request that was valid for an earlier model can break a rule of Claude Opus 5.6. The places to look first depend on the model that you left.

*Coming from Claude Opus 5, Opus 4.8 or Opus 4.7.* Search for code that turns thinking off or forces a tool call. Claude Opus 5.6 allows neither. Omit `thinking` or set its type to `"adaptive"`, and use the `tool_choice` type `auto` or `none`. Separately from errors, expect a lower default effort and a lower per-token price.

*Coming from Claude Sonnet 5.* The same two restrictions apply, and default effort again drops.

*Coming from Claude Sonnet 5.5.* Look for the `between_tools` thinking type, which Claude Opus 5.6 refuses. Confirm too that you meet the data retention requirement of Claude Opus 5.6, and note its lower default effort.

*Your own code looks clean.* Inspect any framework or gateway that tailors requests by model ID. When its release doesn't know `claude-opus-5-6`, it might send settings that the model rejects, or turn away the ID itself.

*Scope.* This entry concerns Messages API code. Agents on Claude Managed Agents have their own steps for moving to a new model.